A 500k-token request sent to Claude Sonnet 4.5 or Claude Sonnet 4 after April 30, 2026 was over the standard 200k-token window and returned an error, even with the long-context beta header attached. The recommended fix was a move to Claude Opus 4.6 or Claude Sonnet 4.6, where a 1M token context window comes at standard pricing and needs no header. The beta retired that day was `context-1m-2025-08-07`.